**Design, data and computing power**

A particular model design, an enormous amount of material to learn from, and a great deal of computing power: those ingredients explain why today's AI systems that generate text exist. In standard terms they are the transformer architecture, vast training data and massive compute. Together the three developments gave rise to modern large language models, the type of generative AI that Anthropic's Claude belongs to.